Counting distinct IDs in a Claude Enterprise usage or cost report can overstate how many claude.ai projects there are, and reading one row can understate a project's cost. Reports can list a single project under two IDs, each with its own row. The case to watch for is a project that was upgraded to the new projects experience, in Usage and Cost Analytics API reports grouped by project, which are in beta.